Prompts sent to the Claude API with an API key, and the responses that come back, cannot be read through the Compliance API, and the same holds for Claude Console workloads. What is visible for them is the Activity Feed, which shows resource events without any prompt or response text. Message content from these workloads surfaces in one case only, when it is a flagged message returned by the Safety Cases API.